Marta runs a four-person design studio and wants a comparison of project management tools, but she has a train to catch in ten minutes. She has been postponing the request because she assumes that closing her laptop will stop the work.

In the unified Claude experience, where chat and Claude Cowork share one conversation, she doesn't need to wait. More involved tasks keep running in the cloud after she closes the laptop or leaves the page. She can type "Research the top project management tools for small teams and write up a comparison. I'll check back later." When she returns, the written comparison is in the same conversation.

There is one exception. A task that requires files or apps on her computer needs Claude Desktop to remain open, so a job that reads a folder on her laptop is not one to start just before shutting the lid.